**Q: How many tools come with the Zoho CRM plugin for Claude? Roughly what areas?**

There are 24. The Zoho CRM listing in the Claude marketplace is an MCP (Model Context Protocol) server, meaning that it gives Claude a set of named tools to call, and those tools cover seven areas of Zoho CRM: the organization, modules, fields, layouts, users, records and notes. Records make up the largest group, with ten tools if `executeCOQLQuery` is counted alongside names such as `Search_Records` and `Upsert_Records`. Four tools deal with users and three with notes. Modules, fields and layouts have two each, and the organization has one, `Get_Organization`.